A contract-bridge coach reasons through each hand and returns Claude's thinking blocks with every request, using a model with preserved thinking. The developer wants to condense old hands while the current hand keeps both its text and its reasoning.

On such models, the outcome depends on how the history is compacted, that is, replaced by a summary:

| Method | Kept turns keep their thinking? |
| --- | --- |
| Compaction on demand (beta) | Yes, under specific conditions |
| Compaction at a token threshold (beta) | No |
| Your own summarizer | No: that thinking fails the prefix check |

Only compaction on demand in the Claude API serves this coach. The app requests the summary with the `compact-2026-09-04` header and the top-level `compaction` parameter, keeps the recent turns, and must meet the conditions that keep their thinking valid.